Three chores eat most of the week for a small team at a travel-booking startup. Tickets sit for days before anyone opens a proposed code change, reviews queue up behind one senior developer, and broken automated builds stall releases. The team lead wants to know whether one product addresses all three.

GitLab's Claude Marketplace listing says GitLab offers AI assistance across the full SDLC, the software development lifecycle, from planning through deployment. It gives three examples that line up with the team's chores. Work items can be turned into merge requests, GitLab's proposed code changes, "in minutes." Inline code reviews are available at scale. Failed pipelines can be diagnosed and fixed. The listing groups these under the heading "Ship faster with quality." The speed and scale descriptions are the listing's own claims about GitLab.